**Who sends Claude Code error reports, and how to stop**

Stack traces and error messages from Claude Code's internals go to a third-party error tracking service only for certain users. The user must be signed in with a Claude Pro, Max or Ultra subscription, run Claude Code v2.1.198 or later, and connect directly to the Claude API, and the organization must not have a zero data retention or HIPAA agreement. For everyone else, error reporting is off. Users who meet all the conditions can opt out with this environment variable:

```bash
DISABLE_ERROR_REPORTING=1
```